A Python service that writes captions for a wedding photographer's galleries logs an identifier for each Claude API call, yet the log line is missing whenever the API returns an error. The code only looks at the returned message, and a failed call never produces one.

The request ID, the unique value in each response's `request-id` header, is read from different places depending on the outcome. After a success, it comes from the response:

```python
client = anthropic.Anthropic()

message = client.messages.create(
    model="claude-sonnet-5",
    max_tokens=1024,
    messages=[{"role": "user", "content": "Caption this first-dance photo set"}],
)
print(f"Request ID: {message._request_id}")
```

After an error response, it comes from the SDK error, which in Python holds it in `request_id`. Note the spelling: `_request_id` with a leading underscore on the message, `request_id` without one on the error.